**Can Claude query our custom modules in Zoho CRM, or just the standard ones?**

Both kinds are covered. The Zoho CRM connector in the Claude marketplace lists a capability called Insights, under which Claude queries standard and custom modules with COQL. Those queries support filtering, sorting, grouping, and pagination, so results can be narrowed, ordered, collected into groups, and retrieved a page at a time. The same capability lets Claude explore the modules themselves and their field schemas, meaning the definitions of the fields that a module contains. You can therefore ask about the records in a custom module and also about how that module is structured.